Threshold compaction (Claude Messages API beta `compact-2026-01-12`) summarizes older context when input tokens reach a trigger. Combined with server tools such as web search, it checks that trigger at the start of each sampling iteration. A single request might therefore be compacted more than once. Whether that happens depends on the trigger threshold and on how much output is generated.